**Q: Our team was thinking of registering all our Claude Code self-hosted runners directly with Anthropic, since it seems simpler. Any reason not to?**

Yes: it opens a path around your self-hosted Agent Proxy. A runner that registers directly must have direct access to the Anthropic API, and for as long as that access stays open, the sessions on the runner can reach the Anthropic API without going through the proxy. In that state you shouldn't rely on the proxy to limit where sessions send data. Keep runners on the default, registering through the Agent Proxy, wherever you can, and reserve direct registration for runners that need it. If you block GitHub hosts at the proxy, also know that direct registration can leave more GitHub access through Anthropic open.